The operations lead at an architecture firm on a Claude Team plan hears the same complaint from several colleagues: they can't get Claude to look anything up online. On Team and Enterprise plan accounts, web search, which lets Claude search the internet for current information, has to be enabled for the entire workspace first. Only an Owner or Primary Owner can do that, in Organization settings > Capabilities (https://claude.ai/admin-settings/capabilities).

Once it is enabled there, any member of the organization can switch it on while starting a chat by clicking the "+" button in the lower left corner of the chat window and selecting "Web search." Members can toggle it off for chats that don't require it. Anyone who has the new Claude experience won't see a toggle, because Claude searches the web when it helps.